Not every failure ratio that appears with a deploy means the deploy broke something. If the ratio jumps from nothing to the alert threshold at the moment of rollout and then stays level, the new build may simply have added instrumentation that counts failures the previous build never reported. Looking for data on that metric from before the rollout should come ahead of labelling the change a regression. This check is part of the "Is it real?" list that the `incident-investigate` skill in Anthropic's claude-tag-oncall plugin uses.